**Anatomy of a Java `BetaRunnableTool`**

`BetaRunnableTool` couples two things in the Claude Java SDK: an input class and a lambda. The tool runner, a beta helper that automates tool execution, invokes the lambda when Claude calls the tool and hands it an instance of the class with the arguments already parsed. Application objects in scope, like the `weatherService` below, are usable inside it. Its return type is `BetaToolResultBlockParam.Content`, so text goes through `ofString()`.

```java
WeatherService weatherService = new WeatherService();

BetaRunnableTool getWeather = BetaRunnableTool.of(
    GetWeather.class,
    input -> BetaToolResultBlockParam.Content.ofString(
        weatherService.currentWeather(input.location, input.unit)));
```